One number, identical to what every other surface in the company produces, is what Anthropic's analytics agent gets when a question maps cleanly to a defined metric. The agent obtains it by calling a function rather than choosing among tables. Skill instructions structurally require Anthropic's internal analytics agents to try this route before anything else. The component behind it, which stores compiled metric and dimension definitions, is the semantic layer, as described by Anthropic's data team in "How Anthropic enables self-service data analytics with Claude" (June 3, 2026).